# How the Zoom Meeting SDK Authenticates a Join

The Zoom plugin, found at `partner-built/zoom-plugin` in Anthropic's `knowledge-work-plugins` GitHub repository, is a Claude plugin for planning, building and debugging Zoom integrations. Among its files is a reference on Meeting SDK authorization. According to that reference, the Meeting SDK authenticates users who join meetings by means of signatures in the form of a JWT, or JSON Web Token. The signature has to be created on a server so that the SDK Secret stays protected.

Two things must be in place before any signature can be produced. A developer needs a Meeting SDK Key and Secret, which come from the Zoom Marketplace at marketplace.zoom.us, where sign-in is required. The developer also needs server-side code that generates the signatures.

The token's payload is made of named fields called claims, and the reference lists six of them:

| Claim | What it holds |
|---|---|
| `sdkKey` | The SDK Key |
| `mn` | The meeting number |
| `role` | 0 for participant, 1 for host |
| `iat` | The issued-at timestamp |
| `exp` | The expiration timestamp |
| `tokenExp` | The token expiration timestamp |

The SDK Key appears in the payload as `sdkKey`, while the SDK Secret is not one of the claims.

Of the six, `role` decides how the user enters the meeting. A value of 0 is the Participant role, and the user joins as an attendee. A value of 1 is the Host role, and the user joins as host. That second option carries a condition: joining as host requires the host key or being the meeting owner.